**Q: I'm reading the raw HTTP stream from the Claude API without an SDK. What order do the events come in?**

As recorded in the Claude Cookbook guide "Retrieval augmented generation" (July 2, 2024, run on older Claude 3 models), a raw streaming response follows this sequence:

1. A `message_start` event opens the stream.
2. Each content block then gets its own start event, delta events and stop event (`content_block_delta` carries the updates, and `content_block_stop` closes the block).
3. `message_delta` events follow the content blocks.
4. A `message_stop` event ends the stream.

Ping events don't have a fixed slot. They can show up at any point, so write your parser to accept a ping between any two of the other events.